Rocket, also known as Rocket.new, is a small software company based in India that builds its product on the Claude Platform. It generates websites and web applications from a single natural language prompt. The output is a multi-page site with working forms, navigation and design decisions already built in, so the user is not required to iterate toward a finished product. Anthropic profiled the company in a customer case study.